Claude Opus 4.6 was "a step change in improvement" for the spreadsheet tool Shortcut, according to Nico Christie of Fundamental Research Labs, the company that makes it. Christie described the effect at three levels of difficulty: "Hard tasks that were impossible became doable. Medium tasks became easy. Easy tasks were just completely saturated." Christie added that it was a total change, in the same way it was for coding.